**Decoding a validation error about mid-conversation system support**

*Got `model_does_not_support_mid_conversation_system` back from a Managed Agents session on Claude Sonnet 5. My JSON looks fine. What's broken?*

The model is the cause. This validation error means Claude Managed Agents rejected a `system.message` event, the event that appends system context during a session, because the agent's primary model doesn't support it. Claude Sonnet 5 is unsupported, while Claude Sonnet 5.5 and later are supported, so reshaping the payload won't help. Use an agent whose primary model accepts the event: Claude Sonnet 5.5 or later, Claude Opus 4.8 or later, Claude Haiku 5.5, or versions 5, 5.1 and 5.2 of Claude Fable and Claude Mythos. Subagent models aren't checked.